The `workspaces` resource in the Anthropic SDKs sits under the client's organization object and wraps the Admin API endpoints for Claude Platform workspaces. Its spelling follows each language:

| Language | Path |
|---|---|
| General form, including Python | `client.organization.workspaces` |
| C#, Go | `client.Organization.Workspaces` |
| Java, Rust | `client.organization().workspaces()` |
| PHP | `$client->organization->workspaces` |

Calls made through any of these paths require Admin API credentials, and keys scoped to a single workspace don't work.